**Our support agent handles billing, shipping and returns, with about ten Agent Skills for each. I was going to attach all thirty on every Claude API call. Any problem?**

That request would exceed the limit: the Claude API supports a maximum of 20 Skills per request. You have two ways to get under it. One is consolidation, where you fold several narrow Skills into broader ones so the total drops; merge only when evaluations confirm the combined Skill performs equivalently to those it replaces. The other is routing by task type. Your application decides whether a request concerns billing, shipping or returns, then sends only that set of roughly ten Skills. Since your Skills already divide into three groups, routing maps directly onto what you have.